Each quarter, an IT administrator at a software consultancy onboards new hires, sets up a separate space for every client project and checks which API keys still exist. He tracks all of it in a spreadsheet and would prefer a Python script.

The Admin API handles these organization tasks. As the Claude Cookbook recipe "Manage your organization with the Admin API" (August 2026) shows, the Anthropic Python SDK exposes it under `client.beta.organization`, in the SDK's beta namespace. Through that entry point he can invite users, create workspaces, audit API keys, provision service accounts and read rate limits. His onboarding list maps to user invitations, his client projects map to workspaces, and his key check becomes an API key audit, all written against `client.beta.organization`.